**Q: Is there a compatibility list for Claude's memory tool? I run one research agent and one browser agent and would like to add it to both.**

You can add it to both, since the long-running agent pattern is memory plus any other tools. The memory tool (`memory_20250818`) is orthogonal to the rest of the `tools` array, meaning it doesn't change how the other tools behave. Web search, code execution and browser use work as they did before. What memory contributes is a place for Claude to write down facts and retrieve them later. Without it, those facts would be lost when the context window resets.